**System CAs are not trusted for tunnel upstreams until enabled**

The system CA (certificate authority) bundle is left out of upstream TLS validation by default, and no other bundle is configured either. A route to an `https://` MCP server therefore starts without a trust anchor for that server's certificate. In MCP tunnels on Claude Platform (research preview), the proxy gets one by turning on `upstream.tls.include_system_cas`, by pointing `upstream.tls.ca_file` at a CA bundle, or by doing both.